A developer porting a scheduling tool's file writer reaches the timestamps and plans to use JavaScript's built-in date object because it is already there.

The run1-toml difference report, in Anthropic's code-migration-kit-with-claude-code repository, recorded what that choice cost in the toml 0.10.2 port. Translation B (scratch) used JS `Date`, whose `toISOString()` always gave UTC with milliseconds, such as `2020-01-02T01:04:05.000Z`. Four behaviors were lost: non-UTC offsets were rebased, naive datetimes (those without an offset) were impossible, date-only and time-only types were unrepresentable, and the `_dump_time` local-time rule was dropped.

Translation A followed the rulebook's S2 rule "do NOT use JS Date" and used tz.ts class stubs holding components plus the raw offset. These could reproduce Python outputs such as `2020-01-02T03:04:05+02:00` and naive datetimes. The report ruled "rulebook right", decisively, saying the rule predicted exactly B's failure modes.